Some organizations keep "Let users access the Office Store" turned off in Microsoft 365, while the standard admin deployment of the Claude add-in begins by turning it on. Admins in that situation deploy with a custom manifest XML file. They download `https://pivot.claude.ai/manifest-excel.xml` and upload it through the custom manifest deployment steps. That file is the Excel manifest, and uploading it deploys Claude for Excel.